`fallback_credit_token` is the Claude API parameter that carries a refusal's credit token on a retry to another model. It belongs to fallback credit, a beta feature enabled by `fallback-credit-2026-07-01`. In the Python SDK, both values go to `client.beta.messages.create`. Writing `token or anthropic.omit` drops the parameter whenever `token` is empty, so one call works with or without a token.

```python
client = anthropic.Anthropic()
response = client.beta.messages.create(
    model="claude-opus-4-8",
    max_tokens=1024,
    cache_control={"type": "ephemeral"},
    messages=messages,
    fallback_credit_token=token or anthropic.omit,
    betas=["fallback-credit-2026-07-01"],
)
```

Here `messages` is the conversation and `token` is the refusal's token or `None`.